**Engineering manager here. What does the Claude Code analytics page track, and can I see which MCP servers my developers use?**

Yes, MCP servers are on the Usage tab. On Claude Team and Enterprise plans, Analytics > Claude Code has three tabs: Productivity, Usage and Value. Usage refreshes daily and shows users with skills, known MCP servers, top skills, top MCP servers, tool usage, feature adoption and sessions by agent type. Productivity focuses on output: PRs and lines of code with Claude Code, adoption, total PRs per user, suggestion accept rate, lines of code accepted, and a leaderboard with an option to export users. Value holds estimates such as productivity lift and cost per PR.